# Self-test: choose the next move after an IP allowlist error

Each item concerns the Claude Admin API's IP allowlist endpoints (beta, `anthropic-beta: admin-ip-allowlist-2026-10-22`), where a write replaces the full list.

1. A 200-range list needs 700 additions and 100 removals. Do you (a) send one request or (b) send at least two?
2. A list holds 1,000 ranges and ten must be replaced safely. Do you (a) add the ten new ones first or (b) free space first?
3. A write returns 409 `ip_allowlist_busy`. Do you (a) wait and resend or (b) contact support?
4. A loop reposts an unchanged list and gets 429. Are those writes (a) counted or (b) free?
5. Reads succeed but writes return 403 `ip_allowlist_changes_disabled`. Is the fix (a) a broader scope or (b) Anthropic support?

## Answers

1. **(b).** That is 800 changes against a cap of 450, so one request returns 400 `ip_allowlist_too_many_changes`. Read, send up to 450 changes with new ranges ahead of those they replace, and continue from each response. Every saved list is live and must contain your address.
2. **(b).** Growing the list returns 400 `ip_allowlist_too_many_ranges`. Remove ranges nothing uses, or combine several into a broader one.
3. **(a).** Another change to the organization was in progress, and a few seconds' wait is enough. The other 409, `ip_allowlist_version_mismatch`, calls for a new read and a reapplied change.
4. **(a).** Each organization has 60 writes and 300 reads per minute, separate from other Admin API endpoints. Wait for `retry-after`.
5. **(b).** Anthropic sets that organization's list. A different scope is also no cure for cloud-platform-managed organizations (403 or 404), for unsupported types such as one no longer on Claude Enterprise (400 `organization_type_not_supported`), or for 403 `sandbox_egress_restricted`, which means the request must leave the network-restricted Claude sandbox.